**Q: Can Akil — New York City edit city records, or give an official ruling on a property?**

It does neither. Akil — New York City, listed in the Claude plugin marketplace, provides read-only access to public records, which means you can look records up through Claude but cannot change them. Akil also does not make official agency determinations, so what it returns about a property should not be treated as an agency's decision. Geography is a third boundary: the listing says that coverage is focused on New York City. Within those limits, it lets you explore properties and permits, public schools, city contracts and spending, organizations, and neighborhood context.